The content block index range is how the Claude API's citations feature locates a cited passage in a custom content document, the document type whose text you supply as a list of content blocks. The range is 0-indexed, has an exclusive end index, and corresponds to the original content list you provided, so index 0 is the first block you sent. The API performs no further chunking on this document type and uses your blocks exactly as given.